An impossible finding during an incident, such as code missing from a file although the template history shows it, points first at the tool that produced the finding. A search tool may mistake a file for binary and skip it without saying so; reading the file at a pinned commit SHA then reveals the code was never gone. Anthropic's On-Call Kit tells this as a fictional example in its deploy-rollout triage reference, under the rule of suspecting the instrument before the system.